Step 1 of Intake & Assessment, the first subskill of the Prior Authorization Review Skill in anthropics/healthcare, is "Collect PA Request Information". Claude gathers four groups of data. Member information covers name, member ID, date of birth and state. The requested service covers service type, description, CPT/HCPCS procedure codes and ICD-10 diagnosis codes, where the type is Procedure, Medication, Imaging, Device, Therapy or Facility. Provider information is the ordering provider's 10-digit NPI. Clinical documentation may arrive as pasted notes, an uploaded file or a summary.